`onMeetingStatusChanged` is the callback of the Zoom Meeting SDK's IMeetingServiceEvent interface that fires when a meeting's status changes, such as joined, ended or failed. It receives a `MeetingStatus` and an integer result:

```cpp
void onMeetingStatusChanged(MeetingStatus status, int iResult) override;
```

The partner-built Zoom plugin's Windows guide notes that most apps only care about this method, though all of the interface's pure virtual methods still have to be implemented.